A data engineer at a secondhand bookstore is wiring the store's reports into the merchant agent from Anthropic's repository anthropics/commerce-agents. The store's platform simply does not track one of the numbers a report expects, and he is tempted to return zero.

The convention in the `merchant_agent` package is different. In snapshots and series, a figure the store cannot supply is `None` with a `note`. Those types are defined in `types.py`, which also defines listings, `DataLimitation`, alerts, issues, pricing context, campaigns, drafts, `StagedChange`, `MerchantSessionContext` and `MerchantSessionState`. His backend therefore sets the missing figure to `None` and fills in the `note`. The repository's `docs/backends.md` covers what to return for a figure the platform cannot supply.